**Getting the YAML block out of a settings file**

Before a bash script can read individual fields from a Claude Code plugin's `.local.md` settings file, it needs the YAML that lies between the `---` lines, without those lines. One command does this:

```bash
FRONTMATTER=$(sed -n '/^---$/,/^---$/{ /^---$/d; p; }' "$FILE")
```

Here `/^---$/d` drops the markers and `p` prints the lines between them. This is the frontmatter extraction technique given in the `plugin-settings` skill of Anthropic's plugin-dev toolkit.